**Q: Our remote MCP server sits behind OAuth. Will Claude's Messages API run the OAuth flow and renew the token when it expires?**

No, that part is yours. With the MCP connector, the beta feature for reaching remote Model Context Protocol servers from the Messages API, your application obtains the access token and refreshes it. You then supply the token as `authorization_token` in the server's `mcp_servers` entry:

```json
"mcp_servers": [
  {
    "type": "url",
    "url": "https://mcp.example.com/sse",
    "name": "example-mcp",
    "authorization_token": "YOUR_TOKEN"
  }
]
```

Because `mcp_servers` is passed on each request, along with a matching `mcp_toolset` in `tools`, put the newly refreshed token in that field on the requests that follow a refresh.